**Logic, layout, brand and CSS tools in the Tally plugin**

The Tally plugin for Claude includes five tools whose names point to logic, layout, branding and styling: `apply_logic`, `set_column_layout`, `extract_brand`, `inspect_custom_css` and `update_custom_css`. They are part of the 24 tools shown on Tally's page in the Claude marketplace, where the plugin is described as a way to create Tally forms faster with AI. The page supplies the tool names without further detail.